A translator bills clients in several currencies through Zoho Books and wants to see, for each invoice, what is still owed, how late it is and whether the client has been chased. The Zoho Books reference of the month-end-prep skill, in Anthropic's Small Business plugin, names the fields that answer this. `total` is the document total and `balance` is what remains unpaid. `status` and `current_sub_status` give the state, and an `overdue` document carries `due_days` as text, such as "Overdue by 323 days". `reminders_sent` and `last_reminder_sent_date` hold the invoice chase history. `has_attachment` shows whether a receipt or document is attached. `currency_code` and `exchange_rate` are set per document, while the `bcy_*` fields are in the base currency.